**Q: I assume Atlan's Analytics Agent plugin spins up extra agents in my session silently. Correct?**

No, not according to Atlan. Its listing in the Claude marketplace says the plugin can run helper agents in your session, and that it tells you before doing so. The listing ties this to two occasions: when you start a build, and when you start an accuracy check. The exact wording, in the plugin's voice, is: "When you start a build or an accuracy check, I can run helper agents in your session, and I say so first." An accuracy check here means scoring your data agent against questions whose answers are already known.